The instrument-data-to-allotrope skill from Anthropic's Bio-Research plugin lists nine native allotropy parsers for plate readers (multi-mode, absorbance, fluorescence), each with its Vendor enum value. They are Molecular Devices SoftMax Pro (`MOLDEV_SOFTMAX_PRO`, .txt), PerkinElmer EnVision (`PERKIN_ELMER_ENVISION`, .csv), Agilent Gen5 (BioTek) (`AGILENT_GEN5`, .xlsx), Agilent Gen5 Image (`AGILENT_GEN5_IMAGE`, .xlsx), BMG MARS (CLARIOstar) (`BMG_MARS`, .csv, .txt), BMG LabTech Smart Control (`BMG_LABTECH_SMART_CONTROL`, .csv), Thermo SkanIt (`THERMO_SKANIT`, .xlsx), Revvity Kaleido (`REVVITY_KALEIDO`, .csv) and Tecan Magellan (`TECAN_MAGELLAN`, .xlsx).